**Q: Our agent makes several Claude API calls to finish one job. I've been averaging cost per call from our logs. Is that a usable baseline?**

It measures the wrong unit. Claude API spend is optimized as cost per completed task, so group your logged `usage` objects by task and sum each group. A job that took seven calls contributes all seven to a single figure. Because the data is already in your logs, this baseline is free.

Price four token counts separately, since each has its own rate: regular input, cache writes, cache reads, and output. Fetch the current rates and cache multipliers from the pricing page when you do the math, because remembered figures are not a reliable basis.